**Q: I'm writing one internal guide for six teams, each on a different Claude SDK. Can I tell everyone to "check the tool results before Claude gets them"?**

That advice needs a line per language. The tool runner, the beta SDK helper that executes tools and loops with the Claude API for you, exposes unsent results unevenly:

- **Python:** call `runner.generate_tool_call_response()`.
- **TypeScript:** call `runner.generateToolResponse()`.
- **Ruby:** no hook returns them, but after `runner.next_message` they are the last entry in `runner.params[:messages]`.
- **C#, Go, Java and PHP:** the runner currently offers no hook for it.
- **Rust:** the SDK has no tool runner, so that team writes the manual loop and handles tool calls and results in its own code.